**The Tomorrow.io Weather MCP App: An Overview**

The Tomorrow.io Weather MCP App is an entry in the Claude marketplace that places interactive widgets inside Claude conversations. Its marketplace listing also calls it Tomorrow.io Weather Widgets. A widget here is a visual display that appears in the chat in answer to a question about conditions somewhere in the world. The app covers four subjects: weather, air quality, pollen, and wildfire risk. For each it supplies live forecasts and conditions for any location.

The data, according to the listing, comes from Tomorrow.io's global weather intelligence platform. The listing also states that every widget draws on real-time data and works for whatever place the user names. It describes the result as a live, at-a-glance widget that takes the place of a wall of text.

Eight widgets make up the app. Three of them deal with the weather itself: Weather Forecast, Weather Summary, and Multi-Location Weather. Three deal with air quality: Air Quality Index (AQI), Multi-Location Air Quality, and Pollutant Breakdown. The remaining two each cover a single subject, with Pollen Forecast handling pollen and Fire Risk Index handling wildfire danger. Grouped this way, the eight widgets line up with the four subjects that the app is built around, so a question on any one of weather, air, pollen, or fire has at least one widget devoted to it.